**Q: I'd like to see legacy and modern MCP behavior side by side, but I don't have servers for both. Is there something ready-made?**

The MCP Inspector repository ships composable test servers, along with JSON configs that reproduce each protocol era locally. Legacy is MCP before the 2026-07-28 revision, and modern is MCP as of it. Clone the repository, build it, and then build the test servers:

```bash
git clone https://github.com/modelcontextprotocol/inspector
cd inspector && npm install && npm run build
cd clients/web && npm run test-servers:build && cd ../..
```

The last line returns you to the repo root, which is where you start a test server. The configs live in `test-servers/configs/`. For logging, for example, `logging-legacy-http.json` and `logging-modern-http.json` cover the two eras.